The prospect-intake skill in Anthropic's Claude for Financial Advisors plugin makes use of a meeting-intelligence tool, for example Zocks, when one is connected. Claude is told to check it for a prior conversation with the prospect and pull whatever facts it already captured, including goals, life details and account mentions. Those facts are reused and cited as coming from that conversation, in place of asking the advisor or prospect again or treating them as missing.